**Q: Am I right that, with the Fysigo plugin, Claude's view is limited to whatever my own Fysigo account shows me?**

Yes, that matches what the Fysigo plugin's listing in the Claude marketplace says: "You sign in to Fysigo once; Claude only sees what you can see in the app." The sentence makes two claims. The first concerns sign-in, which you do a single time with Fysigo. The second concerns visibility, and it ties Claude's view to yours, so something you cannot see in the Fysigo app is not visible to Claude either.

The plugin, which is for users aged 18 and over, reaches the app through the Fysigo MCP connector.